Logs from a ski rental shop's command-line assistant are a jumble. The developer dumps each reply whole and can't tell reasoning from lookups or from customer-facing sentences at a glance.

A Claude API response that mixes thinking and tool calls holds several kinds of blocks in `response.content`, each with its own field. With the Python SDK, iterate over them and match on `block.type`. This suits a claude-opus-5-6 request sent with `thinking={"type": "adaptive", "display": "summarized"}` and a tool whose input has an `id`:

```python
for block in response.content:
    match block.type:
        case "thinking" if block.thinking:
            print(f"[thinking] {block.thinking}")
        case "tool_use":
            print(f"[tool_use] {block.input['id']}")
        case "text":
            print(f"[text] {block.text}")
```

The guard on the first case prints `block.thinking` only when it is non-empty. A `"tool_use"` block keeps its arguments in `block.input`, and a `"text"` block keeps its words in `block.text`. Each log line now starts with a label for its kind.